Custom Agent Skill versions in the Claude Skills API carry auto-generated IDs such as `skver_01AbCdEfGhIjKlMnOpQrStUv`. A custom Skill is a folder of instructions, scripts and resources that you upload yourself, and updating its files means creating a new version. In a Messages request, the Skill's `version` field can hold `"latest"`, which always uses the most recent version, as in this Python `container` value:

```python
container = {
    "skills": [
        {
            "type": "custom",
            "skill_id": "skill_01AbCdEfGhIjKlMnOpQrStUv",
            "version": "latest",
        }
    ]
}
```